**Q: I've got eight tools in my TypeScript MCP server, and each makes its own HTTP calls and formats its own output. What should I be pulling out into shared code?**

The Node/TypeScript guide in the mcp-builder skill of Anthropic's anthropics/skills repository, written for projects already on v1 of the MCP TypeScript SDK, says an implementation "MUST prioritize composability and code reuse" and names five things to extract. Operations used across multiple tools belong in reusable helper functions. HTTP requests should go through shared API clients instead of duplicated code. Error handling logic should be centralized in utility functions. Business logic goes into dedicated functions that can be composed. Finally, markdown or JSON field selection and formatting should be shared, which covers your per-tool output code.